**First week with the `anthropic` gem. When a Claude API call blows up, which exception do I rescue, and how can I tell what kind of failure it was?**

For errors that the API returns with a status, rescue `Anthropic::Errors::APIStatusError`. In the Anthropic Ruby SDK this class exposes a `.type` field meant for programmatic error classification. Its values are Symbols, for example `:rate_limit_error` or `:overloaded_error`, so compare with Symbols and not Strings. Those two are examples among other types, which is why a default branch is useful:

```ruby
begin
  client.messages.create(...)
rescue Anthropic::Errors::APIStatusError => e
  case e.type
  when :rate_limit_error then puts "Rate limited"
  when :overloaded_error then puts "Overloaded"
  else puts e.type
  end
end
```